A dental-supply reseller automates order entry in an old desktop application, with one deployment on Amazon Bedrock and another on Google Cloud. After the team points both at Claude Haiku 5.5, launched October 7, 2026, every request fails with a 400 error. The cause is the computer use tool version carried over from Claude Haiku 4.5: Claude Haiku 5.5 rejects `computer_20250124`.

The replacement depends on the platform:

| Platform | Use on Claude Haiku 5.5 |
|---|---|
| Claude API | `computer_toolset_20260801` toolset |
| Google Cloud | `computer_toolset_20260801` toolset |
| Amazon Bedrock | `computer_20251124` |

A single find-and-replace therefore will not fix both deployments. The Google Cloud one moves to `computer_toolset_20260801`, the Bedrock one moves to `computer_20251124`, and the reseller's configuration should choose the identifier according to where each request is sent.